**Q: My MCP tool takes a pressure value, and I worry about an agent passing it in the wrong units. Is anybody discussing how tools should describe physical values?**

That concern falls under "quantities, units, uncertainty," which is in scope for the Scientific Computing Interest Group of the Model Context Protocol (MCP) community. The topic covers how to represent physical quantities with their units of measure, dimensional information, quantity kinds, and the uncertainty in tool inputs and outputs. The purpose is to let agents and clients establish guardrails that enforce physical constraints. A tool like yours, where a pressure number is ambiguous without its unit, makes a relevant use case to bring. The group's initial agenda lists a quantities extension for tool schemas as an open discussion topic.